**Letting users sign in to Google from inside Claude Desktop on 3P**

An organization whose users have Google accounts, and which doesn't want to install tools or distribute a credentials file, can have people sign in through the app itself. This works for Claude Models on Google Cloud (Anthropic managed), Anthropic's Claude API billed through Google Cloud, on Claude Desktop on 3P version 19.28495.1 or later. The ID and secret of the project's OAuth client go into **Google OAuth client ID** and **Google OAuth client secret**, while **Google OAuth scopes** gets no value. The **Credential kind** to select for this in-app Google sign-in is **Interactive sign-in**.